**`status.active`, `status.available` and `status.draining` in `anthropic_beta_external_storage`**

These are three nested schemas under `status` in the `anthropic_beta_external_storage` data source of the Anthropic Terraform provider, which is in public beta. The data source describes a storage bucket in an organization's own cloud account, to which Anthropic writes inference data from each attached workspace. All three schemas carry the same pair of read-only attributes: `healthy`, a Boolean, and `last_checked_at`, a String.

```
status.active.healthy              (Boolean)
status.active.last_checked_at      (String)
status.available.healthy           (Boolean)
status.available.last_checked_at   (String)
status.draining.healthy            (Boolean)
status.draining.last_checked_at    (String)
```